Keeping the browser on your own site is the required response to a callback that fails verification while someone signs up from your connector in Claude (beta). Show your own error page and leave Claude's `redirect_uri` unused, unlike a declined permission screen, which does redirect to Claude. Two checks trigger this. One is a returned `state` that corresponds to no saved Claude request and to no flow begun by your product. The other is an `iss` value that is absent or incorrect.